The Internet Computer (ICP) is where apps end up when they are built through one of the connectors in the Claude marketplace. That connector's own listing characterizes ICP as a cloud that is sovereign and serverless and that remains under the user's control. Every app, without exception in the listing's wording, is deployed there by Caffeine, an AI app builder that works with Claude.